**Cowork plugins are file-based**

A plugin for Anthropic's Cowork is made of up to four kinds of component: skills, connectors, slash commands, and sub-agents. Every one of them is file-based. Anthropic says that this design makes plugins easy to build, edit, and share, and it suggests that users try customizing each plugin using Claude so that it suits them and their team.